**Pull request description: make our login server survive Claude's redirects**

*Summary.* Our authorization server supports sign-up from a Claude connector, where Claude's dialog box offers **Continue with Claude** or, on the test page, **Use a different login**. Signing in with Claude is in beta, so its parameters and behavior can change. This PR fixes three faults.

*1. Lost request.* Claude's request was gone when people came back to us. The session cookie was `SameSite=Strict` and is now `SameSite=Lax`. We also reset the session at login, so the pending request is now copied into the new session.

*2. Stuck after a form post.* The browser stayed on our page because the `form-action` directive in our Content Security Policy blocked the redirect. Two origins are added: `https://auth.claude.com` and the origin of Claude's `redirect_uri`.

```text
Cookie attribute, before: SameSite=Strict
Cookie attribute, after:  SameSite=Lax

Added to form-action:
  https://auth.claude.com
  <origin of Claude's redirect_uri>
```

*3. Both dialog options behaved identically.* We checked the three possible causes in the recommended order:

- A browser logged in to our product can make the server skip to the permission screen for either option. We logged out and retried, with no change.
- An authorization URL that carries its own `idp_hint` value stops Claude from adding `idp_hint=claude`. Ours has none. If it had, the step would be to tell Anthropic support.
- The server might not read the parameter. This was our bug, and the handler now reads `idp_hint`.

*Reviewer note.* Log out of the product before testing item 3, or the first cause can mask the fix.